A quantitative researcher has built her own stock scores and her own way of grouping companies. Copies sit in spreadsheets across the team, and two portfolio managers keep arriving at meetings with different versions.

Omega Point, the investment intelligence platform with a connector for Claude, lets users bring their own signals. Proprietary quant scores, per-security exposures and custom classifications can be hosted as content sets, which is Omega Point's name for these hosted collections. The stated purpose is that the whole team analyzes "from one shared source of truth," alongside Omega Point's partner data ecosystem. For the researcher, this means hosting the scores and the custom classifications on Omega Point as content sets, so that both managers work from the same version. The connector requires an Omega Point account.